Three things about host, port, and username can keep an upgraded self-hosted Claude Managed Agents server from starting, no matter which release it came from. A username containing `:` is the first. The second is a port list that is neither a single port nor one port per host. The third is a host that isn't named anywhere. Review every database connection string for these while the old release is still running. A missing host can be supplied in the string itself, in its PostgreSQL service file, or through `PGHOST`.